A backend developer has spent an hour with Claude Code on a payment bug and wants to hand the rest to a different model. When she makes the switch, Claude Code asks her to confirm, and she wonders why.

The reason is the prompt cache, the saved state that lets the server skip reprocessing the unchanged beginning of a request. Lydia Hallie's article "Maximizing the value of your Claude Code sessions" explains that every model has its own cache. After `/model`, the next turn prefills the entire conversation, meaning the model reads it in again at full price. `opusplan` is affected too, because it switches models every time she goes in or out of plan mode.

Changing `/effort` has the same result, since the effort level is part of what the cache is keyed on. That is why both commands ask for confirmation in the middle of a conversation.